`cmek_not_ruled_out` covers three situations involving customer-managed encryption keys (CMEK): the organization uses CMEK, it is approved for CMEK, or Anthropic can't rule CMEK out for its setup. The Claude Tag API (beta, Claude Enterprise only) sends this code with status `400` and refuses the same Bundle changes as for `cmek_operation_unsupported`: adding repositories or plugins, and adding or updating credentials or domain entries. Ask the Anthropic account team what the organization can change.